**Estimated thinking tokens while streaming in Java**

A Java application that streams a response can receive an estimate of tokens inside the thinking block deltas. SDK support for this arrived on 2026-05-21 in release 2.34.0 of the Anthropic Java SDK. The beta that supplies these streamed estimates is called thinking-token-count.